**Databases on AWS: What the Plugin Is For**

Databases on AWS is a plugin listed in the Claude plugin marketplace on claude.com. Its listing summarizes it as "Expert database guidance for the AWS database portfolio" and names four kinds of work: designing schemas, executing queries, handling migrations, and choosing the right database for a workload.

The marketplace shows a developer tier on the listing, and for this plugin the tier is Verified. Verified plugins come from developers whose identity Anthropic has verified, so the label is a statement about who the developer is.

While the summary speaks of the AWS database portfolio as a whole, one of the included components, dsql, is devoted to building with Aurora DSQL. The listing characterizes Aurora DSQL as a serverless, distributed SQL offering with which applications can be developed.

The tasks credited to dsql overlap in part with the plugin's overall summary. Both mention executing queries and handling migrations. Both also address schemas, with the summary speaking of designing them and the dsql description speaking of managing them. The dsql description then goes further with four tasks that the summary does not name: diagnosing query plans, diagnosing cluster performance, loading data, and developing applications. Choosing the right database for a workload appears only in the summary of the whole plugin.